# Questions after updating Claude Code (June 2026 releases)

**The "setup issues" line under the logo has vanished. Were my problems fixed?**
Not necessarily. Claude Code 2.1.183 (June 19, 2026) removed that startup line altogether. Configuration issues are shown by running `/doctor` or by using `--debug`.

**Clicking a URL in fullscreen mode does nothing. Is it broken?**
No. Version 2.1.181 (June 17, 2026) changed fullscreen mode so that opening a URL takes Cmd+click on macOS or Ctrl+click, the way native terminals behave.

**Why won't `/bug` submit my report?**
Check whether you wrote a description. The 2.1.178 release (June 15, 2026) made a description mandatory before `/bug` submits. It also stopped using model-refusal text as the title of the GitHub issue.

**I use Amazon Bedrock. Why don't my exported credentials refresh every hour any more?**
Version 2.1.176 (June 12, 2026) changed the caching of credentials obtained from `awsCredentialExport`. They had been cached for a fixed 1 hour. After the change they were cached until their own `Expiration`, so the cache lifetime follows the value that comes with the credentials.

**How do I tell whether these changes apply to me?**
Print the installed version and compare it with the numbers above:

```bash
claude --version
```

An installation at 2.1.183 or later comes after all four changes. One at 2.1.178 has the `/bug` and Bedrock changes but predates the fullscreen click change and the removal of the startup line.